**Four mistaken beliefs about approvals in Claude API agents with async tools**

Async tools return results that can land much later in the conversation than their calls. Teams adopting them for deploys, refunds or payments can be misled by these beliefs.

**"Claude will see that the approval hasn't arrived and hold the step back."** Claude's reading of a tool result is not a control to rely on. The application's own code is the main safeguard, and any approval or check that a risky step needs must be enforced there.

**"We send results only in `tool_result` blocks, so nothing else can be mistaken for one."** Outside text also reaches Claude in `user` messages, for example a log that a user pastes or a message that the application relays. While a call is running, Claude sometimes takes such text for that call's result, however strictly the application delivers real results. What Claude makes of that text must not decide whether a risky step runs.

**"A `user` message came just before the risky call, so the user agreed."** After Claude ends its turn, the application can send a `user` message containing nothing but late results, the delayed results of async calls. The user didn't write it. Approval logic must not count it as consent to a risky call in Claude's next response.

**"With code checks in place, injected text is harmless."** It is true that tool output can't bypass checks in the application's code. Injected text can still sway the choice among approved steps or listed values, and the timing. Careful handling of untrusted output shrinks this exposure without closing it.